Programme notes for an orchestra's season sit in a folder as PDFs, one per concert. The box-office system is written in Java, and its maintainer has a path for each PDF but hasn't worked out what to pass to Claude Platform's upload call.

The Anthropic Java SDK accepts files through the `MultipartField` class, built here around an `InputStream`. For a local PDF, open the path with `Files.newInputStream(...)`, give the stream to `value(...)`, and set the content type to `application/pdf`:

```java
FileUploadParams params = FileUploadParams.builder()
    .file(
        MultipartField.<InputStream>builder()
            .value(Files.newInputStream(Paths.get("/path/to/file.pdf")))
            .contentType("application/pdf")
            .build()
    )
    .build();

FileMetadata fileMetadata = client.files().upload(params);
```

Replace `/path/to/file.pdf` with the location of each concert's notes. `Files` and `Paths` come from `java.nio.file`, `MultipartField` from `com.anthropic.core`, and `FileUploadParams` and `FileMetadata` from `com.anthropic.models.files`. The upload returns a `FileMetadata` object.